An issue with a confidence score of 80 or above, on a scale of 0 to 100, is usually correct, and the cutoff that removes lower-scoring issues keeps noise out of the review. Users are therefore advised to rely on the scores and trust the filtering. Both claims are made by the README of Anthropic's Code Review Plugin, whose `/code-review` command reviews pull requests with multiple agents.